**I'm new to the Claude for Manufacturing plugin. I heard it can rank our worst machines, so I assume that's its own report somewhere?**

No, it is a mode inside the breakdown-diagnosis skill. That skill has a batch mode called the bad actor ranking, and it is built as a mode of the skill rather than a separate report.

The two modes answer different questions. Normal mode asks what is wrong with one machine right now, goes deep on that single asset, and is written for a technician holding a wrench. Batch mode asks which machines are hurting the plant most over time. It ranks every asset and is written for a maintenance manager holding a budget.